**How to fill in a contacts file for tres-import-contacts**

These steps prepare a spreadsheet for tres-import-contacts, the skill in the TRES Finance plugin for Claude Code that adds address book entries (contacts) to TRES.

1. **Start from a list of addresses.** The usual starting point is the file of unidentified addresses produced by the export-3rd-party-contacts skill; importing it once it is filled in is the second half of that workflow. A CSV or XLSX from elsewhere also works if it maps addresses to names.

2. **Keep the three headers.** The skill looks for Contact Name, Contact Address and Contact Tag, matching them case-insensitively. Reordering columns is harmless, and the export's "Address details" columns can stay because extra columns are ignored.

3. **Name only the addresses you recognize.** A row with an empty Contact Name is skipped, on the reasoning that the address has not been identified yet. A row with an empty Contact Address is skipped as well.

4. **Add tags if you want them.** Contact Tag is optional. Separate several tags with commas, for example `Exchange, Custodian`. The skill splits on the commas, trims each tag and drops empty strings. It also trims whitespace around names and addresses.

5. **Put a correction below the original.** When an address appears more than once, compared case-insensitively, the last occurrence is kept because it is likely the corrected one, and you are warned about the duplicates.

6. **List every tag that a contact should end up with.** The TRES GraphQL mutation that sets tags, `setCustomAccountNameLabelTags`, replaces the existing list and does not append to it. A contact that holds `["Exchange", "Custodian"]` and is imported with `["Vendor"]` loses both old tags. The skill tells Claude to warn about this for contacts being updated that already have tags.